**Why an async tool conversation lost its cache**

When cached input stops matching in a Claude Messages API conversation with async tools, check what happened just before. If you introduced the wait tool, `tools` changed, and that invalidates the cache. If the prior response was empty or omitted from `messages`, the slow call's follow-up result can invalidate everything from the previous result onward. If the prior response ended at a `compaction` block, invalidation can begin at the call's latest result before that block. Outside these situations the follow-up, called a late result, is appended at the end and usually leaves the prompt cache alone.